**Q: So in math-olympiad a single verifier objection throws the proof out, correct?**

Not correct. One objection is not enough. The math-olympiad skill in Anthropic's claude-plugins-official repository has several verifiers, agents that attack a proposed proof without seeing each other's verdicts, and it combines their verdicts in an asymmetric vote. The thresholds are "4-to-confirm, 2-to-refute": confirming a proof takes four verifiers, while refuting it takes two. The skill explains the refutation threshold by saying that one flaky verifier doesn't kill a correct proof, but two dissents do. The vote is called asymmetric because the number needed to confirm is higher than the number needed to refute.